**Q: Can I make Claude Code go back to the directory I started in after every shell command? I don't want a `cd` into some subfolder to stick.**

Use the environment variable `CLAUDE_BASH_MAINTAIN_PROJECT_WORKING_DIR`. It makes Claude Code return to the original working directory after each command in the main session. Although the name says Bash, it covers both Bash and PowerShell commands.

You can set it in your shell before launching `claude`, where it lasts for that terminal session. To have it apply every time `claude` runs, add it under the `env` key of a settings file such as `~/.claude/settings.json`.